Capturing past as well as current activity in Claude's browser and desktop apps, down to each prompt, response, and attachment, can speed investigations and help demonstrate compliance. Semantic DLP (data loss prevention) from Concentric AI does this through the Claude Compliance API, and it also reveals which AI tools employees use, shadow AI among them. Prompts and responses come through the API for Claude Enterprise only; Claude Platform exposes activity feed events.